# Troubleshooting: your custom tool answer changed nothing

**Context.** Claude Managed Agents (beta), a session with async tools. The agent's scripts call a custom tool, and your code supplies the results.

**Symptom.** Your code answered a call. The thread went `running`, then idle again, and the call's outcome stayed the same.

**Likely cause.** The server had already closed the call. An answer for a closed call has no effect on it, even though the thread's status can flip that way.

**Confirm it.** Look for a `user.custom_tool_result` that your code didn't send, with `is_error` set to `true`. The field is `isError` in Java and PHP and `IsError` in C# and Go. Closed MCP calls appear as `agent.mcp_tool_result`, and closed built-in calls as `agent.tool_result`.

**Find out why.** Ending a script closes its open calls, including those that wait on you. Check for these causes:

1. You interrupted the agent, or the agent ended the script.
2. The server couldn't resume the script.
3. The thread's open scripts passed their shared memory limit.
4. The session hit its budget, and a rule at the cap ended the script.
5. An error ended the scripts.
6. A stop other than the budget failed the thread of a workflow run.

**A false lead on the primary thread.** You may find `tool_use_limit_reached_error` (the tool use limit) or `compaction_limit_reached_error` (the compaction limit) near the closed call. On the primary thread, new calls can run after either stop, and your next message leaves scripts open, so the error doesn't explain the close. On a workflow run's thread, consider cause 6.